# Review: A Runbook for Testing Third-Party stdio Servers

A teammate proposed these steps for trying a package in the MCP Inspector (v2):

```
1. Set MCP_INSPECTOR_SECRET_KEY to encrypt secrets.json.
2. Paste the vendor's server.json into the web client and confirm.
3. No container needed: the Inspector hides its environment from the server.
4. Put HTTP and SSE servers in a container for isolation.
```

**Step 2: say what to read before confirming.** The web client displays the exact command and each environment-variable value before it saves an imported `server.json` launch, and it requires confirmation. It flags runtime-control variables such as `NODE_OPTIONS` and `npm_config_registry`. It rejects outright a package with an invalid environment-variable name or unsafe tokens, while flagged variables are left for the person confirming to judge.

**Step 3: the premise is only half right.** A stdio server, which is a local process the Inspector starts, gets its configured `env:` and a short allowlist: `HOME`, `LOGNAME`, `PATH`, `SHELL`, `TERM` and `USER` on macOS and Linux. The key from step 1 is not passed directly. However, the process runs with your user's privileges. It can open `secrets.json`, read `oauth.json` and your catalog, and usually read the Inspector's environment, key included, through `/proc/<pid>/environ`. The allowlist is hygiene, not isolation.

**Requested change.** Connect a stdio server directly only when you would trust it with those secrets. For any other, make the stdio command a container:

```
docker run -i --rm --network none <image>
```

**Step 4: remove it.** HTTP and SSE servers run no local code when the Inspector connects to them, so they need no process isolation.